# Practice problems: the first days on a rolled-back release

These exercises cover self-hosted Claude Managed Agents after a rollback, which is a return to the release that ran before an upgrade.

**Problem 1.** The old release has been deployed without errors. A product team asks to restart its clients at once. What has to happen first?

*Answer.* Restart any port-forward and any workers that you stopped. Start a session and ask the agent to run a command. Clients come back only if the command runs. If the check fails, or if an earlier step failed, troubleshoot the deployment.

**Problem 2.** An operator's shell has `ANTHROPIC_API_KEY` exported for an unrelated script. She is about to run Docker Compose commands for the stack from that shell. What is the consequence, and what is the fix?

*Answer.* Compose would pass the value to the server, and the server would use it for model calls. The same holds for `ANTHROPIC_BASE_URL` and `ANTHROPIC_AUTH_TOKEN`. She clears all three beforehand:

```bash
unset ANTHROPIC_BASE_URL ANTHROPIC_API_KEY ANTHROPIC_AUTH_TOKEN
```

**Problem 3.** Idle cleanup, which deletes a session's `/workspace` files after a set idle time, was turned off for the rollback. The deployment runs 0.17.x. Which resource needs monitoring, and can cleanup be re-enabled to relieve it?

*Answer.* Watch disk space, because idle sessions keep their files while cleanup is off. On 0.17.x or earlier, cleanup stays off until the next upgrade. After a recent backup restore, it also stays off until the usual idle limit, such as 7 days, has passed since the restore.